Halfway through migrating a reporting service, a data engineer finds that her usage allowance is too low for the rest of the job. Her company buys its Claude Enterprise plan through AWS Marketplace, and she wants to ask for more room from inside her terminal. The command is `/usage-credits`. Claude Code 2.1.248 added it for three kinds of organization: Enterprise organizations billed through AWS Marketplace, self-serve Enterprise, and Enterprise trials.

```
/usage-credits
```

The command lets a member request a higher usage limit from their admin, so what she sends is a request addressed to her organization's administrator. A colleague at a company that is still on an Enterprise trial, or one that signed up through self-serve Enterprise, can use the same command in that version.